A backend developer has been handed a security problem to fix and wants a plan to work from. He is checking whether a plugin for Claude has anything aimed at fixing problems, including ones tied to packages.

Pi Security's plugin in the Claude marketplace lists three tools for remediation plans, meaning plans for fixing a problem:

```
pi_remediation_plan_fetch
pi_package_remediation_plan_prepare
pi_package_remediation_plan_fetch
```

One name is general, `pi_remediation_plan_fetch`. The other two add `package` after the `pi_` prefix and come as a pair, one ending in `_prepare` and one in `_fetch`. Only the package variant has a `_prepare` tool among the plugin's 21 tools. These three also differ from the plugin's findings and threat model tools in their verbs: they use `fetch` and `prepare` where those use `get` and `list`.